**Opting in to log messages on an MCP request**

Log messages are opt-in for each request in the Model Context Protocol (MCP) 2026-07-28. A server MUST NOT send `notifications/message` notifications for a request whose `_meta` metadata names no log level. The former `logging/setLevel` RPC has been replaced: the client now places a `LoggingLevel` value, such as `"info"`, in the request itself, under the optional key `"io.modelcontextprotocol/logLevel"`. That key carries a deprecation of its own, made under SEP-2577 as of protocol version 2026-07-28, though the specification retains it for twelve months or longer.